After a workspace allows a session's inference geography again, the next step is to send a message to the session. That two-part fix applies to Claude Managed Agents (beta) sessions with async tools whose model request failed because the geography was disallowed. The failure is easy to misread: the stream shows `model_request_failed_error`, the same type as other failed model requests, and its text names no geography.